**Q: My plan is to add the fallback credit beta header only on the retry, once I've seen a refusal. Any problem with that?**

Yes, by then it's too late. On Claude Platform, a refusal has a fallback credit token only when the request that was refused had the `fallback-credit-2026-07-01` beta. The token is what lets a retry on another model bill previously cached tokens at the cache read price instead of the write price. If the original request lacked the beta, its refusal has no token for you to send. Include the beta on every request that might be refused. Fallback credit itself has no charge.